**Once I have `after_id`, can I drop the other query parameters on page two onward?**

Keep them. When you page through Security posture activities in the Compliance API Activity Feed, the query stays the same for the whole run. Work out `created_at.gte` one time, when the run starts, in UTC and URL-encoded. Then send identical filters and the same `order` with every page, adding only the cursor:

```text
first page:  GET /v1/compliance/activities?{query}
later pages: GET /v1/compliance/activities?{query}&after_id={cursor}
```

Here `{query}` holds `activity_types[]=org_security_control_attestation_updated`, `created_at.gte`, `order=asc` and `limit=5000`, and `{cursor}` is the `last_id` of the page you just read. With `order=asc`, passing `last_id` as `after_id` gives you the next page of newer activities.